`createRenderer()` is the global function that Step 5 of the Zoom plugin's Windows raw video capture guide uses to create the video renderer. It takes the address of `videoHelper`, an `IZoomSDKVideoSource*`, and the delegate that will receive frames. If creation fails, the example deletes the delegate and returns. The guide says to use `createRenderer()`, not `CreateRenderer()` or `new`.

```cpp
IZoomSDKVideoSource* videoHelper = nullptr;
ZoomSDKRendererDelegate* videoDelegate = new ZoomSDKRendererDelegate();

SDKError err = createRenderer(&videoHelper, videoDelegate);
if (err != SDKERR_SUCCESS || !videoHelper) {
    delete videoDelegate;
    return;
}
```